`claude self-hosted-runner setup` is the guided setup for a Claude Code self-hosted environment, which runs cloud sessions on your organization's infrastructure (public beta, Team and Enterprise plans).

```bash
claude self-hosted-runner setup
```

It opens an interactive Claude Code session that walks you through creating the environment in the admin UI, starts a local runner process, confirms that the runner registers, and writes a cheat sheet to `./runner-setup/CHEAT-SHEET.md`. It needs an Owner sign-in. On versions older than 2.1.224, you get a Claude session with the command's words as the prompt instead of the guided flow.